**Core features of Claude for M365 on every sign-in path**

Claude for Excel, PowerPoint, Word and Outlook offer the same three core capabilities with a Claude account and through a third-party platform (Amazon Bedrock, Google Cloud Vertex AI, Microsoft Foundry or an LLM gateway). Users can chat with a spreadsheet, deck, document or email. The add-ins can read and edit cells, slides, formulas and document text. In Outlook, they can read, search and triage the mailbox and calendar.